Ravi, an IT lead on Claude's Enterprise plan, built a project for company questions. He wrote its instructions himself, configured its connectors by hand, and has to edit it whenever he wants it to improve.

Claude enterprise search replaces that upkeep. A standard Claude project is a general-purpose, user-created workspace: users customize the system prompt, configure connectors manually each time, and the project stays static unless someone changes it. Enterprise search, the "Ask Your Org" project on Team and Enterprise plans, is specialized for organization knowledge search. Anthropic manages its system prompt and optimizes it for search, the project is automatically provisioned for the organization, guided onboarding recommends connectors, and improvements arrive automatically from Anthropic. For work that needs his own system prompt, Ravi would still use a standard project.